A developer making a sales dashboard wrote a friendly one-line summary for the spreadsheet instructions she gives Claude: "I can help you process Excel files". A colleague proposed "You can use this to process Excel files" instead. Both of them were writing as if for an app store listing.

This line is the `description` of an Agent Skill, and neither version should be used. The description is injected into the system prompt, where an inconsistent point of view can cause problems with discovering the Skill. For that reason it should always be in the third person, with no "I" or "you" voice.

The good form is "Processes Excel files and generates reports". She puts wording like that in the `SKILL.md` frontmatter and adds when the Skill should be used.